**If I have Claude create a monitor through the Bronto connector, it'll go live and start paging our on-call person right away, won't it?**

It won't. Monitors created through the Bronto connector are always created muted, so nothing pages anyone until you have reviewed the monitor in Bronto. Claude can take the query that exposed a problem and turn it into a monitor, so that the same problem is caught automatically next time. Two kinds are supported: threshold monitors and no-data monitors. Either can carry an optional AI investigation prompt. Because of the muted default, the review in Bronto is a step you have to take yourself before the new monitor alerts anybody.